After installing a documentation plugin, a product designer who occasionally writes front-end code went looking for the special command that would switch it on for each question. With Context7, Upstash's plugin that brings current library documentation into Claude Code, she can simply ask: its README says the plugin works automatically when the user asks about libraries. The README gives three example questions in ordinary language:

- "How do I set up authentication in Next.js 15?"
- "Show me React Server Components examples"
- "What's the Prisma syntax for relations?"

The examples cover a setup task for a named version, a request for code examples and a syntax lookup. The designer can type her question about a library into Claude Code in the same way.